**The three pre-pass gates**

Three gates stand before a round's full eval pass in the `/claude-api hillclimb` loop for a Claude-powered app. The premise probe confirms on one case that a changed config lever is accepted. The resolved-scope printout shows case count × reps × model × estimated cost for comparison with the approved plan. The canary, used before an unattended or expensive pass, compares one case's error and latency profile with the baseline's. No gate costs more than a single case, whereas the pass costs all of them.